Is the bigger option really smarter, or does it only sound that way? A computer science teacher preparing a lesson on coding assistants wants an answer she can attribute to someone. Lydia Hallie's article "Choosing a Claude model and effort level in Claude Code," dated July 7, 2026, takes up the expectation that larger models like Claude Fable 5 give smarter output than Claude Sonnet and calls that assumption accurate. Its stated basis is that Anthropic's largest models are more capable according to industry-standard benchmarks. The teacher can therefore present it as Anthropic's claim, resting on benchmark results. The same article treats a second common assumption, that a higher effort level means Claude thinks longer before answering, as incomplete, because effort covers more than thinking time.